The settings file of a sailing club's weekend briefing writer, built in C#, names a multi-region Vertex AI endpoint. Its developer is moving to Claude Models on Google Cloud (Anthropic managed), the Claude API that Anthropic operates and bills through Google Cloud Marketplace, and he can't find where that region should go.

It has nowhere to go. Vertex AI's regional and multi-region endpoints have no equivalent on the Anthropic-managed platform. The location setting, `ANTHROPIC_GOOGLE_CLOUD_LOCATION`, defaults to `global` and should be left there. For that reason the question of where data must be located belongs at the start of the move, before he swaps in `AnthropicGoogleCloudClient` (in beta).

If the club decides that it wants inference in the US only, that choice is made per request. Each request carries `inference_geo: "us"`, while the location remains `global`.